**Q: How many tools does the Lusha plugin for Claude expose, and which ones cover search and prospecting?**

The Lusha plugin for Claude lists 24 tools, and 11 of them deal with search and prospecting. The two general searches are `contacts_search` and `companies_search`. Prospecting comes as matching sets of three. For contacts they are `prospecting_contact_search`, `prospecting_contact_enrich` and `prospecting_contact_filters`. For companies they are `prospecting_company_search`, `prospecting_company_enrich` and `prospecting_company_filters`. The last three of the 11 are `decision_makers_search`, `lookalike_companies` and `lookalike_contacts`. The other 13 tools in Lusha's marketplace listing cover signals, recommendations, website visits, account usage and purchase options.